Adding files to Claude Managed Agents is a beta capability tied to the header `managed-agents-2026-04-01`. It lets an agent read and process files in its session sandbox on the Claude API, Amazon Bedrock, Claude Platform on AWS, and Claude Models on Google Cloud (Anthropic managed), with beta status on all four. It is not eligible for zero data retention (ZDR), except for self-hosted Managed Agents under Legacy ZDR. Sessions are stateful resources, and their transcripts persist until you delete them.